A high school math teacher is grading an AI-written algebra lesson and reaches a rubric row that asks for a classroom routine meant for young children. Should the lesson be marked down for lacking it? Under the rubrics in the GitHub repository anthropics/k12-teacher-skills, it should not.

Each rubric CSV has a `Conditional` field. When that field is non-empty, holding a value such as `K-5` or `ELA-Gr8+`, the criterion applies only when the condition is met. If the condition isn't met, the criterion is skipped, not failed. The evals README gives two examples. A criterion requiring CGI-style number talk structures applies to K-5 math only, so the teacher skips it for a high school lesson. A criterion requiring source range applies to social studies but not to ELA (English language arts).